**Claude Opus 4.6 and Sonnet 4.6 output token limits in Claude Code 2.1.77**

Claude Code 2.1.77, released on March 17, 2026, raised two output token limits. The default maximum output for Claude Opus 4.6 was increased to 64k tokens. The upper bound was increased to 128k tokens, and that second change applied to both Opus 4.6 and Sonnet 4.6. The 64k default was reported for Opus 4.6 alone.